Priya runs operations at a logistics firm. A dispatcher who never connected a Claude account has been messaging Claude one-to-one in Slack since last Monday, and Priya wants to know how long the company will pay for it.

Claude Tag, Claude working in Slack, lets a full workspace member without a connected Claude account use one-to-one DMs for a limited time, billed to the organization's usage balance. Claude stops answering on the organization's bill once the member reaches any one of three limits, each counted per member:

* **Time:** 7 days from the member's first DM billed to the organization.
* **Spend:** $50 of usage, or the organization's **Default spend limit** when that amount is lower.
* **Sessions:** 50 sessions.

Whichever limit the dispatcher hits first ends the organization-billed DMs. The limited time runs once for each member, so it doesn't renew. These limits don't apply in group DMs.